To let Claude send tool requests to Autodesk Fusion, a user has to turn on a setting in Fusion's preferences. The path starts at Preferences, goes to General, then to API, and ends at the entry for the server. Written in full it is Preferences > General > API > Fusion MCP Server, and it enables the Fusion MCP server that links Claude to a live Fusion session.